**Matching an agent's job to a built-in tool**

List what the agent has to do, then pick from the eight built-in tools of the Claude Managed Agents (beta) agent toolset. Looking at files in the sandbox calls for `read`, `glob` or `grep`. Changing those files calls for `write` or `edit`. Getting pages or search results from the web, which arrive through Anthropic's servers, is the job of `web_fetch` and `web_search`. Running an arbitrary command, including one that sends a request to an allowed host, takes `bash`. An agent that only reads sandbox files can do without the other five tools.